**Orchestrators, hooks and git pushes under the egress rule**

If your self-hosted Claude Code setup has an orchestrator, a `spawn-runner` hook for starting runners, lifecycle hooks, or a runner that pushes using your own git credentials, consider each of them when you restrict outbound access with the runner egress rule. That rule lets the runner's user reach only the self-hosted Agent Proxy, a public beta. For these four items, the thing to plan for is traffic that skips the proxy.